A craft brewery's batch-planning agent reaches Claude Mythos 5.2 through a cloud provider. Some long sessions end in a 400, and the developer has searched for a dashboard explaining why earlier reasoning was rejected.

The preserved-thinking check compares replayed `thinking` blocks with the system prompt, tools and messages that produced them, and on every platform its result is visible only in the response. The agent has to log responses itself. Whether the diagnosis header, which names the first failing block's cause, is forwarded on a 200 is up to the platform, so the logging should not depend on it.

If the platform lacks the controls (the preserved-thinking header and the `drop_block`/`error` field), the opt-in test does not apply. Recovery from the 400 is then strip-and-retry: remove the thinking, resend the request, record the strip and persist it.